**Two separate questions: when to check, and when to act**

How often the certificate is examined and how early it gets replaced are configured independently in Anthropic's Helm chart for MCP tunnels, a Claude Platform research preview. Under programmatic access, a CronJob called `<fullname>-cert-renew` executes `setup renew-cert` once a day and does nothing until 30 days or less of validity remain, unless you change those defaults. Tracking expiry and verifying each renewal stay with you. The timing, `0 0 * * *` UTC by default, lives in `serverCert.cronSchedule`, and the threshold lives in `serverCert.renewBefore`.